**Receiving audio and 720P video once raw recording is on**

Starting raw recording in a Zoom Meeting SDK bot is followed by two subscriptions, one per media type, in the meeting-bot code of the partner-built Zoom plugin for Claude. Video of the active speaker at 720P comes through a renderer, which is given a delegate object to receive the frames:

```cpp
IZoomSDKRenderer* renderer = nullptr;
createRenderer(&renderer, new VideoRawDataDelegate());
renderer->setRawDataResolution(ZoomSDKResolution_720P);
renderer->subscribe(activeSpeakerUserId, RAW_DATA_TYPE_VIDEO);
```

Audio is subscribed just before that and takes a single line, built on `GetAudioRawdataHelper()`:

```cpp
GetAudioRawdataHelper()->subscribe(new AudioRawDataDelegate(), true);
```